Packages with names of the form `*-httpx2` may look like drop-in replacements for an `httpx` tracing or mocking library after an upgrade to `anthropic` Python SDK 1.x, which runs on the `httpx2` fork. Swapping one in is not the recommended remedy for missing traces or ignored mocks. The recommended step is to keep the existing library and call `httpx2.alias_httpx()` before that library or `httpx` is imported. Any `*-httpx2` name should be verified as a real, populated release before a project adds it as a dependency.